**Q: In the Legal Productivity Plugin's sample playbook, is each clause basically "what we want, what we'll accept, when to escalate"?**

A: Yes, for the most part. The example `legal.local.md` template in anthropics/knowledge-work-plugins records each contract clause as a standard position, usually an acceptable range or alternative, and an escalation trigger:

```markdown
### Limitation of Liability
- Standard position: Mutual cap at 12 months of fees paid/payable
- Acceptable range: 6-24 months of fees
- Escalation trigger: Uncapped liability, consequential damages inclusion
```

Three clauses vary the pattern. Governing Law uses `Preferred` in place of `Standard position`. IP Ownership has no acceptable alternative, and Data Protection has a `Requirements` line where an acceptable alternative would go. All six clauses have an escalation trigger. The values are U.S.-based examples.